**I'm new to this. If I connect Datadog to Claude, can it look up my hosts, services and dashboards?**

The Datadog connector for Claude includes a search tool for each of those, plus one for service dependencies. Hosts are covered by `search_datadog_hosts`, services by `search_datadog_services`, service dependencies by `search_datadog_service_dependencies`, and dashboards by `search_datadog_dashboards`. All four follow the same naming pattern, `search_datadog_` followed by the thing being searched. Services and service dependencies are separate tools with similar names, so it helps to read the ending carefully. These four are part of the 24 tools listed for the connector on Claude's marketplace.